The `telemetry.*` hook in Claude Code's `telemetry` mod (a plugin built into the CLI whose behaviour lives in a hooks module) is a gate over the `telemetry.log` and `telemetry.mark` events. It lets a `telemetry.log` entry addressed to `collector`, the telemetry collector an operator configured, go on whoever raised it. For every other call it checks the caller: the built-in tier and the engine pass, and so does a row or mark from an official plugin. Any remaining caller is refused. If the gate itself throws, the call is refused as well.